**The Claude directory submission portal: an overview**

The Claude directory is where plugins for Claude are listed, and Anthropic has launched a new submission portal for getting a plugin into it. Developers on paid Claude plans can use the portal to submit their plugins.

Two kinds of submission are accepted. In the first, the developer points the portal at a remote MCP server. In the second, the developer submits a GitHub repo that bundles MCP servers and skills. A plugin can therefore reach the directory either as a reference to a remote server or as a repository that holds servers and skills together.

Checking begins without a wait. Every submission is validated and safety-scanned as soon as the developer sends it, and this applies to both kinds. The portal then serves as the place to follow the review: it displays the plugin's review status along with any recommended changes.

Approval and publication are separate events. After a plugin is approved, the developer decides when to publish it, so the timing of the release belongs to the person who submitted the plugin. The path through the portal thus runs from submission, through validation and the safety scan, to review, approval and a release on the date the developer picks.